When an NDA defines confidential information too broadly, one fix is to narrow it to two kinds of material. The first is information marked or identified as confidential. The second is information that a reasonable person would understand to be confidential, judging by its nature and the circumstances of disclosure. That edit serves a standard position under which the definition covers only non-public information disclosed in connection with the stated purpose and carries clear exclusions. Both the position and the redline come from the `triage-nda` skill of the Legal plugin in Anthropic's knowledge-work-plugins repository.